# Troubleshooting: A Claude Code Variable Seems to Have No Effect

**Symptom.** You set an environment variable, but Claude Code behaves as if you hadn't, or uses a different value.

**Likely cause.** Several variables fall back to a default or adjust the value when it is outside what they accept.

| Variable | Accepts | Otherwise | Version |
|---|---|---|---|
| `CLAUDE_CODE_GATEWAY_MODEL_DISCOVERY_TIMEOUT_MS` | Milliseconds in plain digits | `0`, negatives and other spellings keep `3000` | v2.1.269 or later |
| `CLAUDE_CODE_GOAL_CHECKIN_MINUTES` | Whole minutes in plain digits, at most `10080` | Treated as unset, so `30` applies | v2.1.234 or later |
| `CLAUDE_CODE_IDLE_COMPACT_MIN_TOKENS` | A positive whole number | Ignored; the default is `200000` | v2.1.290 or later |

**Zero differs by variable.** For goal check-ins, where Claude is asked to check on background work that keeps an active goal waiting, `0` turns the feature off. For the `/v1/models` discovery request enabled by `CLAUDE_CODE_ENABLE_GATEWAY_MODEL_DISCOVERY`, `0` keeps the three-second timeout.

**Idle compaction has a floor.** Its variable gives the context size in tokens at which idle compaction applies to a conversation, and `50000` is raised to `100000`. Disabling the feature takes `idleCompaction` set to `false`.

**Paths are checked too.** On Windows, `CLAUDE_CODE_GIT_BASH_PATH` locates a Git Bash install that isn't in PATH. A missing path, or a file not named `bash.exe`, `sh.exe`, `bash` or `sh`, is ignored in favor of auto-detection, and `--debug` shows the warning. Before v2.1.219, Claude Code exited at startup on a missing path and used any existing file as the shell unchecked.